A Claude Code session running on another vendor's model can start failing on every turn once that model's smaller context window is full, and it can stay that way until `/clear`. The background is a change in Claude Code 2.1.323: for a model ID it doesn't recognize, the tool now assumes a 1M window where it used to assume 200K. Two controls are available. The `/autocompact` command makes compaction come earlier, and one setting keeps the 200K figure, which Anthropic's changelog advises applying before such sessions fill:

```
CLAUDE_CODE_DISABLE_1M_CONTEXT=1
```